**Pointing `web_fetch` at my dev server**

*Beginner here. I want my Claude Managed Agents agent to read pages from my test box, so I tried `localhost`, then its IP address, then `devbox.local`. All refused. Why?*

None of those can appear in a `web_search` or `web_fetch` domain list, whether `allowed_domains` or `blocked_domains`. The platform rejects:

- IP addresses in any form
- `localhost`
- single-label names such as `intranet`
- hosts ending in `.localhost`, `.local`, `.internal`, `.localdomain` or `.invalid`
- bare TLDs and registry suffixes such as `com` or `co.uk`

Each returns a 400 `invalid_request_error` whose message names the list and the zero-based index, for example `allowed_domains.0: IP addresses are not supported...`. Both web tools run on Anthropic's servers in every environment type, not on your machine.